**Q: Why is there a lag when I press `←` to send my session to the background? Sometimes it takes several seconds.**

A tool was probably mid-run. Claude Code gives a running tool up to about ten seconds to finish before moving the session, and Claude then picks the response up in the background. The wait is longer if a foreground subagent is running or a permission prompt needs your answer.

To skip the wait, press `←` a second time and the session moves immediately. Be aware that foreground subagents restart from the beginning if you do that while they're running.

If `Backgrounding cancelled` appears, follow the instruction in the message and press `←` again. This shortcut opens agent view, a research preview feature.